Devika, a platform engineer, keeps her company's settings as JSON and dislikes retyping them into web forms. Her colleague on the help desk only needs to adjust a single value now and then. Both work with Claude Desktop on third-party (3P), configured from the Enterprise Admin Console on claude.ai.

The console's configuration can be written in three ways:

- Enter each value in its field, in the **Desktop 3P** section of **Organization settings**.
- Import a configuration file.
- Replace the whole configuration as one nested JSON document with the Admin API.

Fields suit the help desk's occasional edits. Devika can import a file or send JSON in an Admin API request. The Admin API route replaces the whole configuration, so her document has to contain every setting she wants the configuration to hold, including the ones she isn't changing.